A workload such as a GitHub Actions job can call the Claude API without holding a long-lived static API key. It relies on a short-lived OIDC token from an identity provider that you already run, and the SDK exchanges and refreshes tokens automatically. Setup takes place in the Claude Console, where issuers and federation rules are defined. Besides GitHub Actions, the providers include Kubernetes, SPIFFE, Okta, Microsoft Entra ID, Google Cloud, and AWS IAM, among others. This authentication method, released May 4, 2026, is Workload Identity Federation.